A backlog of old incident tickets needs relabeling before a verified organization launches its new search portal. The developer wrote a loop that sends tickets to Claude Mythos 5.1 one at a time and waits for each reply. The estimate is 40 million input tokens and 6 million output tokens, and the manager wants a smaller number.

The Batch API fits this job, since the tickets are a pile of separate requests and no user is waiting on any single one. On Claude Mythos 5.1, requests sent through the Batch API get a 50% discount on both input and output. The base prices are $10 per million input tokens and $50 per million output tokens, so the batch prices work out to $5 and $25.

At base prices, the backlog costs $400 plus $300, or $700. Through the Batch API it costs $200 plus $150, or $350.